The ID of a sign-in connection, the lasting link between an app and a user's Claude account, survives repeat sign-ins in the beta for signing in with Claude. For sign-ins that ask only for sign-in scopes, two cases exist. If the user approves offline access (which lets the app keep its access) again, the connection keeps its ID and takes the new scopes, and the earlier tokens end. If the later sign-in has no offline access, the connection and its tokens don't change.